Marcus has an External Key ID, a value starting with `ekey_`, and wants a user profile's US traffic for Claude on Google Cloud's Agent Platform to use that key. He would like a command to run from a terminal.

The Claude API's beta endpoint Update Google-Managed Data Controls does it by enabling `cmek`, the customer-managed encryption key control, with a key for region `us`:

```bash
curl https://api.anthropic.com/v1/user_profiles/$USER_PROFILE_ID/providers/google/data_controls \
    -H 'Content-Type: application/json' \
    -H 'anthropic-version: 2026-10-21' \
    -H 'anthropic-beta: user-profiles-2026-09-04,google-managed-data-controls-2026-09-01' \
    -H "Authorization: Bearer $ANTHROPIC_API_KEY" \
    -d '{
          "cmek": {
            "type": "enabled",
            "external_key_ids": {
              "us": "ekey_01SDCCSbTxrXDpWc1phhtcfK"
            }
          }
        }'
```

Marcus sets `USER_PROFILE_ID` to the profile's `uprof_...` ID and replaces the sample key ID with his own. The request is a POST. It omits `storage`, so the profile's bucket settings do not change.